**Noise as the yardstick for Claude API latency experiments**

Run the same Claude API workload twice over the same eval tasks and the two results can differ, in seconds and in quality score. A measured latency search, which weighs many speed changes to one workload on an eval, measures that gap first and calls it the noise.

The measurement is simple. The current setup, known as the baseline, runs alone, twice, side by side over identical tasks. No candidate change rides along in this first run, so whatever separates the two copies cannot be credited to a change.

Having the noise in hand means the decision rules can be written with their numbers filled in. The doubled run serves two further purposes: it feeds the prices in the plan, and it feeds the eval check that comes before every search.

Three later decisions lean on the noise:

- **Quality near the bar.** A point estimate that lands within the noise of the quality bar earns another pass before anyone calls it a success or a failure.
- **Cost near the limit.** The cost limit per task is applied to whole configurations, a configuration being one combination of model, effort and thinking. A cost per task within the noise of the limit counts as inside it. The phrase "no more than today's cost" gets the same reading.
- **Early elimination.** The quick first pass drops a configuration that falls a set margin under the quality bar. One example margin is the quality noise plus a few points.